An unfamiliar twelve-digit AWS account number appears in the IAM trust settings of a furniture-assembly help bot, and the developer on duty wants to know whose it is. In the Terraform setup for Enterprise Frontier Safeguards (EFS) on Claude Platform, `804820989669` is Anthropic's AWS account, the one whose callers the bucket's roles trust. That account exists only in the standard AWS regions, which is why the file works nowhere else.

Two name patterns narrow down who calls what:

```hcl
storage_callers = "arn:aws:iam::${local.anthropic_account_id}:role/anthropic-storage-broker-*"
review_callers  = "arn:aws:iam::${local.anthropic_account_id}:role/anthropic-review-broker-*"
```

The transcripts role, through which Anthropic writes under `transcripts/`, is called by roles matching `anthropic-storage-broker-*`. The review role, which writes cases and reads your responses, is called by roles matching `anthropic-review-broker-*`.